`write:members` is the Enterprise Admin API key scope behind four member actions in Admin API user management: changing a member's role, removing a member, signing a member out everywhere (in beta), and creating or withdrawing invites. Group changes are not part of it. Creating, renaming, or deleting a group, and adding or removing the members of a group, belong to another scope, `write:rbac_groups`.